After a two-week pilot, a security lead at a design agency decides that staff should no longer run Claude tasks without prompts. Several people still have such tasks open. Mei, who maintains the configuration, plans to delete the line she added so that the profile looks as it did before.

She should edit the line instead. In Claude Desktop on 3P, the key `skipApprovalsEnabled` controls the **Skip all approvals** permission mode, available in Claude Desktop 20.3155.0 or later, in which Claude works through a task without asking and without review by a safety classifier. To end the mode in tasks that are already open, an administrator sets the key to `false` instead of removing it:

```json
{
  "skipApprovalsEnabled": false
}
```

Mei keeps the key in the configuration with that value.